"What do we have to remember between runs?" asks the engineer building a checker for Anthropic's access records at a coffee subscription service. His draft stores only a timestamp of the last success.

For the Access Transparency transparency log (beta, Compliance API), a timestamp proves nothing. API responses are untrusted until they verify against two things the customer holds. One is the origin, `axt.anthropic.com/<organization UUID>`, derived by the customer. The other is the checkpoint saved on the previous run, which is the signed statement committing to every log entry so far.

His job therefore needs two paths. On the very first run, with nothing saved, it fetches the latest checkpoint from the checkpoint endpoint. On every later run, it requests a consistency proof from the tree size it saved. At the end of each run it saves the checkpoint it verified, which becomes the next starting point.